**Claude Agent SDK and OAuth for MCP servers**

The Claude Agent SDK, in both TypeScript and Python, does not open a browser or run an interactive OAuth flow when it connects to a Model Context Protocol (MCP) server. MCP is the open standard for connecting AI agents to external tools and data sources, and its specification supports OAuth 2.1 for authorization. The SDK leaves that sign-in step to you: complete the OAuth flow in your own application and pass the resulting access token in the server's `headers`.